**Which query parameters control how much tool data the Compliance API returns for a local session, and what values are legal?**

There are two on `GET /v1/compliance/apps/sessions/local/{session_id}/messages`, the Claude Enterprise endpoint for transcripts of sessions run on users' machines. `tool_use_input_max_bytes` caps a tool call's input and `tool_result_max_bytes` caps a tool result. Each defaults to 10,000 bytes. A value of `-1` asks for the server maximum, about 1 MiB per string, and anything above that maximum is clamped down to it. Zero is refused with 400 Bad Request.

```bash
curl --fail-with-body -sS -G \
  "https://api.anthropic.com/v1/compliance/apps/sessions/local/clls_01HxKpLmNoPqRsTuVwXyZaBc/messages" \
  -H "x-api-key: $ANTHROPIC_COMPLIANCE_ACCESS_KEY" \
  -H "anthropic-version: 2026-10-21" \
  --data-urlencode "tool_use_input_max_bytes=-1" \
  --data-urlencode "tool_result_max_bytes=50000"
```